After adding the Auxi plugin to Claude, a university lecturer tries to get help with a lecture deck and wonders whether anything else has to be set up on the laptop first. There is a condition on the PowerPoint side. The Auxi plugin, which lets Claude work on PowerPoint presentations through auxi, states in its Claude marketplace listing that "the auxi add-in must be running in PowerPoint for most tools." Adding the plugin supplies the auxi connector and a skill that teaches Claude which tool answers which request, but that alone does not satisfy the requirement. Before asking for work on the slides, the lecturer should make sure the auxi add-in is running in PowerPoint. The condition covers most of the tools, not necessarily all of them.